**A connector is missing when I DM Claude in Slack. We're on the Team plan and it's a custom one. What do I check, and in what order?**

A one-to-one DM with Claude Tag uses the connectors on your own claude.ai account, so start there. First confirm your Claude account is connected: DM `@Claude`, and it prompts you if it isn't. Next, open `https://claude.ai/customize/connectors/yours` and check that the connector is listed and isn't asking you to connect it. Because yours is a custom connector, note that on Team and Enterprise plans an Owner has to add it to the organization before you can connect it. Once it's connected, send Claude a new top-level direct message.